An accessibility checker sends several agents through a web app's code, and each returns loose paragraphs that the developer parses with regular expressions to fill a dashboard.

Anthropic's orchestration mode example for the Claude API gives subagents a custom `report_findings` tool so that results arrive as structured JSON. Its description says to call it exactly once, when done investigating, and that the call ends the task.

The schema requires `summary`, two or three sentences of synthesis, and `findings`, an array of objects. Each object requires `claim` (one sentence), `evidence` (file, line or command output) and `severity` (`high`, `medium`, `low` or `info`). An illustrative input:

```json
{
  "summary": "The signup form was reviewed. One input lacks a label.",
  "findings": [
    {
      "claim": "The email input has no label.",
      "evidence": "signup.html, line 42",
      "severity": "medium"
    }
  ]
}
```

The dashboard can read those fields directly.